Subagent delegation goes one level deep in Claude Managed Agents (beta). A subagent is an agent that receives a task from the agent that the session runs, and the chain of delegation stops with it. Control stays with the delegating agent throughout: that agent assigns the tasks, reads the report that each subagent sends back, and determines what happens next.